**PowerShell 7 as the fix for a short-lived background service**

PowerShell is what lets the Claude Code background service on Windows, the process hosting background sessions, outlive the terminal. When Claude Code has started the service without PowerShell, the service stops as soon as the terminal is closed. Two remedies exist: install PowerShell 7, or ask the administrator to unblock PowerShell. Either one lets the service continue running after the terminal is gone.